**Q: Is Civic IQ free to try in Claude? What's behind the paywall?**

There is a free plan, and it needs no credit card, but a Civic IQ account is required either way. Civic IQ is a Claude marketplace listing that offers sales intelligence for selling to US state and local government. Its free plan includes three things: RFP (request for proposals) search, signal search and limited contact lookups. Signals are projects that agencies discuss in public council and board meetings. Five features are part of paid plans: vendor spend, contracts, nearby agencies, digest workspaces and alerts. Alerts are saved searches whose new results arrive by email daily or weekly.